Before shipping a log-triage bot for a game studio, a developer starts writing a shell wrapper that traps stop signals, so that restarts don't leave tool calls dangling. The bot's sessions run on the studio's machines through the `ant` CLI worker for Claude Managed Agents (beta), the self-hosted process that claims sessions and runs their tool calls.

The wrapper isn't needed. The `ant` CLI handles both SIGTERM and SIGINT itself, with no setup. On either signal it cancels any in-flight tool call, posts the error result for that call, and marks the work item, the queue entry for the session, as `stopped`.

What remains for the developer is to stop the worker with SIGTERM and leave it time to finish before a hard kill, because a killed process runs no teardown.